Ramp Data, a plugin in the Claude marketplace for searching and analyzing Ramp spend, has a listing that describes both its users and who cites it. The listing says Ramp Data is used by founders, procurement leads, researchers, investors, and policy analysts. It also claims that Ramp Data "is cited by leading publications like NYT, WSJ, Bloomberg, and more."